The primary thread of a Claude Managed Agents (beta) session has exclusive access to the advisor, a model consulted mid-turn for strategic guidance such as planning an approach or reviewing work before finishing. Subagents, the agents to which the session's agent delegates tasks, can't consult it. Enabling `advisor` in the agent's `multiagent` block therefore gives the ability to one thread only, however many subagents the session has. Advisor models aren't available on Amazon Bedrock.